Claude's Compliance API, introduced by Anthropic on August 20, 2025, is meant to help Enterprise organizations meet regulatory requirements. Compliance teams can use it to build continuous monitoring and automated policy enforcement systems. Administrators can use it to integrate Claude data into their existing compliance dashboards, to flag potential issues automatically, and to manage data retention through selective deletion.